When a name or term is missing from `CLAUDE.md`, the compact working-memory file, a fallback is needed that covers every person and every term. That fallback is allowed to grow indefinitely, and it serves as the complete "decoder ring" for a workplace's shorthand. In the memory-management skill, which belongs to the productivity plugin in Anthropic's GitHub repository anthropics/knowledge-work-plugins, the file searched at this point is `memory/glossary.md`.